**I'd love to use message threads, but I'm curious what Anthropic actually holds on to. Does it sit in a database? And would trying threads hurt ZDR for the rest of our app?**

A thread is never written to durable storage. On the Claude API, a message thread (`/v1/messages` with `thread`) keeps its conversation, system prompt and tools in memory, encrypted under a server-managed key. Deletion happens no more than 1 hour after the thread was last used. Threads are still ineligible for zero data retention (ZDR), whether Legacy ZDR or the beta Enterprise Frontier Safeguards (EFS ZDR), and ineligible for HIPAA readiness. Using them has no effect on your use of other ZDR-eligible features.